`log_level` is an optional setting of `mcp-proxy`, the proxy in the Claude Enterprise MCP tunnel stack. It accepts four values: `debug`, `info`, `warn` and `error`. When the field is omitted, the proxy uses `info`. On Docker Compose it is written in `config/mcp-proxy.yaml`, and on Helm it goes under `gateway.config` in `values.yaml`, as shown here.

```yaml
gateway:
  config:
    log_level: warn
```